**How to gather context the way the Claude Code team does**

At Code w/ Claude SF 2026, Fiona Fung, Director of Engineering for Claude Code and Claude Cowork, described how her team found answers about its code. When engineers wrote the code, the first step was usually to find the author. Because all of the team's pull requests were assisted by Claude, she said, "Who made this change?" was no longer sufficient. The norm she described runs as follows.

1. **Identify what you actually need to know.** You might be looking for who caused a regression, for an expert to answer a customer question, or for context on a decision.
2. **Ask Claude first.** Put that question to Claude and consider whether it can answer directly, with more data and context.
3. **Ask "Is there a way to automate it?"** The team asked this no matter what the original question was. Fung's example was summarizing customer feedback channels each morning, a ritual she once did manually with her coffee and later had Claude run automatically in the background.

This habit operated inside a small set of rules. Fung named three non-negotiable core team principles: relentlessly dogfood the product, keep the team as flat as possible, and don't hesitate to kill processes that no longer work. Dogfooding meant that every team member, cross-functional partners included, used Claude Code and also Claude Cowork. Team members had explicit permission to question old processes and kill them.

Beyond such mandated principles, the team left other matters to its pods, which are small sub-teams. Each pod had room to adapt how it used Claude for triage, how it ran planning rituals or standups, and which workflows got "Claudified" first.